**Filtering and binarizing peaks for better clusters**

Peak data that clusters poorly can be improved in two steps. First, `VarianceThreshold(threshold=0.05)` from scikit-learn is fit on `adata.X`, and only the more variable peaks it supports are kept. Second, `adata.X = (adata.X > 0).astype(np.float32)` binarizes the data into zeros and ones. The scvi-tools skill in Anthropic's Bio-Research plugin, stored in the GitHub repository anthropics/knowledge-work-plugins, lists these two fixes in its troubleshooting guide for clustering problems with the PeakVI model.